**Help desk thread: "Which Claude export or API gives me this data?"**

**Requester (FinOps analyst):** I need usage and cost figures for Claude. Someone mentioned a CSV download in the admin settings. Is that it?

**Platform admin:** That download is the audit log export. It is on the Data and privacy page under Organization settings in claude.ai (https://claude.ai/admin-settings/data-privacy-controls), and owners and primary owners use it to get a CSV of organization events. For aggregated usage and cost, Anthropic has two analytics APIs: the Claude Enterprise Analytics API and the Claude Code Analytics API. They serve IT, FinOps, and platform teams.

**Requester:** Security told me that they already have an API key for Claude data. Can I reuse it?

**Platform admin:** Their key is for the Compliance API, which returns per-event records for security, legal, and compliance teams. It answers a different question from yours. The analytics APIs and the Compliance API use different keys, and each family is provisioned separately, so your access needs its own setup.

**Security engineer (added to thread):** While we are here, is that CSV just the Compliance API in file form? I could script around it.

**Platform admin:** No, the export is a separate feature and much narrower. Its lookback window is capped, CSV download is the only output, and it has no access to chat, file, or project content. For ongoing programmatic use, standardize on the Compliance API.

**Resolution:** The FinOps request moved to analytics API provisioning. The security engineer's script targets the Compliance API. The audit log export stays available to owners and primary owners for manual downloads.